Most calls in an application may share one retry and time policy while a single call needs its own. The Anthropic TypeScript SDK handles this with request options placed after the request parameters, as below, where `maxRetries` allows five retries. A per-call time limit looks like `{ timeout: 120 * 1000 }`, in milliseconds for each attempt. Client-wide values go in the constructor, such as `new Anthropic({ maxRetries: 0 })` for no retries. Any `timeout` value, at either level, disables the long-request check.

```typescript
await client.messages.create(
  {
    max_tokens: 1024,
    messages: [{ role: "user", content: "Hello, Claude" }],
    model: "claude-opus-5-6"
  },
  { maxRetries: 5 }
);
```